Orchestration patterns and exact endpoint paths live in different places in the rest-api skill of the Zoom plugin, the partner-built Claude plugin in anthropics/knowledge-work-plugins. For patterns, the skill's `examples/` directory is the place to look, but it is not canonical for path names. For discovering Zoom Calendar API endpoints and taking inventory of them, the intended file is `references/calendar.md`, which sets out this division in its own notes.